A media librarian at a museum is given access to the bucket where recorded lectures are stored. She asks the developer how the stored files are named, so that she can find everything from one meeting.

The developer followed the Amazon S3 archiving example in the Recording & Transcription guide of the Zoom plugin for Claude. There, the object key, which is the name of a file in S3, is built like this:

```javascript
const key = `recordings/${meetingUuid}/${file.file_type.toLowerCase()}.${file.file_extension}`;
```

Every key begins with `recordings/`, followed by the meeting's UUID, its unique identifier. The file name is the Zoom file type in lowercase, such as `mp4` for MP4 or `transcript` for TRANSCRIPT, then a dot and the value of `file.file_extension`. Files from one meeting therefore share the prefix `recordings/${meetingUuid}/`.